**Who answers questions about Claude Code features**

Questions about Claude Code's own features, asked inside Claude Code, go to a built-in helper agent that normally runs on Haiku. A different model is possible under two conditions together: your cloud provider account or LLM gateway lacks the default Haiku, and you have not pinned one. The helper can then take the model named in `CLAUDE_CODE_SUBAGENT_MODEL`, and otherwise the model of your conversation. This helper is `claude-code-guide`.